**What the Monday sweep post contains**

The weekly follow-up sweep is a post you schedule with Claude Tag (Claude in Slack) in your own channel, the one shared only by you and Claude. Set for Mondays and told to keep listing items until they are marked with a ✅, it lists every commitment in that channel that isn't done yet. Reacting ✅ once you finish one removes it from the list. Each remaining item appears again the following Monday.